**Q: Size limit on `read_page` output?**

It's 50,000 characters. The `read_page` tool, part of the browser toolset in the Claude Platform's beta Messages API, returns the page's accessibility tree, and that output is capped at 50,000 characters. When a page exceeds the cap, there are two ways to narrow the read. One is to pass `ref`, an element reference, so that only the subtree under that element is returned. The other is to set a smaller `depth`, the maximum tree depth, which defaults to 15. This input uses both:

```json
{"ref": "ref_7", "depth": 5}
```